**Browser sign-in works, then the managed MCP server fails to connect**

A user completes the browser part of sign-in, but Claude Desktop still can't connect to the managed MCP server. This pattern fits an identity provider that rejects token requests lacking the OAuth client's secret while the entry supplies only **Client ID**. Two additions resolve it: **Authorization server**, and the secret itself through either **Client secret** or **Client secret helper script**. To confirm the diagnosis, open `main.log` on the user's device and look for the token endpoint's error, for example `client_secret is missing`.